Moving a Claude API service account between the `"admin"` and `"developer"` roles is done with one field in an update request. Those two strings are the available org-level roles, and whichever is sent replaces the current one; sending `"admin"` may call for a user OAuth token or Console session. Leaving the field out keeps the existing role, and so does a `null` value. The field is `organization_role`, an optional body parameter of the Update Service Account endpoint.